**Q: How do I get Terraform to list just the skills we made ourselves, without the ones Anthropic made?**

Use the optional `source` argument of the `anthropic_beta_skills` data source in the Anthropic Terraform provider. It is a string that filters skills by where they come from. Setting it to `"custom"` returns only user-created skills, which is what you want here. Setting it to `"anthropic"` does the reverse and returns only Anthropic-created skills.

```hcl
data "anthropic_beta_skills" "ours" {
  source = "custom"
}

data "anthropic_beta_skills" "from_anthropic" {
  source = "anthropic"
}
```

The filter applies only when you provide the argument. The matching skills appear in each data source's read-only `items` list.